**`results.json` in tau2-bench and its `reward_info.reward` field**

`results.json` is the file that Sierra's tau2-bench writes for a run, always under `data/simulations/<name>/results.json`. According to `tau2-bench.md`, a reference file of the eval-audit-and-sweep skill in Anthropic's "Picking the Right Model" workshop materials, each such file has a `simulations` list. Every entry in that list carries a `reward_info.reward` value, which records the outcome of the simulation. A reward of 1.0 means a pass.